Tidying up before a demo, a freelance designer who codes her own sites goes through the tool servers listed in Claude Code. She removes several old ones without trouble, but an entry whose name begins with "claude.ai " won't go away. Claude Code explains:

```
Names that start with "claude.ai " are claude.ai connectors, which Claude Code can't remove
```

A related wording is `claude.ai connector, Claude Code can't remove it`. The prefix, including its trailing space, marks the MCP server as a claude.ai connector, and removal from within Claude Code isn't possible for those. Repeating the attempt won't help. The topic to look up for these messages is disabling claude.ai connectors, so she turns to that instead of deletion.